**The hooks/hooks.json wrapper format**

A Claude Code plugin's `hooks/hooks.json` file uses a wrapper format, according to the plugin-dev hook-development skill. The `hooks` field is required and contains the actual hook events. The `description` field is optional and briefly explains the hooks. The skill calls this the plugin-specific format:

```json
{
  "description": "Brief explanation of hooks (optional)",
  "hooks": {
    "PreToolUse": [...],
    "Stop": [...],
    "SessionStart": [...]
  }
}
```